# Code review: a Python formatter for Compliance API activities

This function formats activities already fetched from the Compliance API endpoint `GET /v1/compliance/activities` and parsed into Python dictionaries.

```python
def summarize(a):
    t = a["type"]
    if t == "admin_api_key_created":
        return a["admin_api_key_id"], a["scopes"][0]
    if t == "admin_api_key_updated":
        return [(u["type"], u["current_value"]) for u in a["updates"]]
    if t == "admin_request_resolved":
        assert a["resolution"] == "decision"
        return a["admin_request_id"], a["decision"] == "approved"
    if t == "admin_setup_checklist_step_delegated":
        return a["step"], a["delegate_user_id"]
```

**Created keys.** `scopes` lists the scopes granted to the new admin API key. It is optional and is empty for legacy non-scoped admin keys, so `a["scopes"][0]` can fail in two ways. Return `a.get("scopes", [])`.

**Updated keys.** The `updates` array on a rename, activation or deactivation is optional too. Each entry's `type` is `"name"`, `"status"` or `"unspecified"`. The code keeps `current_value`, the value just after the change, and drops `previous_value`, the value just before it. Report both, along with `admin_api_key_id`.

**Resolved requests.** Remove the assertion. A `resolution` of `"decision"` means an admin of the organization approved or dismissed the request, but the field may also be `"unspecified"` or null, is omitted on records stored before it existed, and may gain values over time. The boolean also merges `"dismissed"` with `"unspecified"`, so return `decision` unchanged. Include `request_type` (for example `"role_upgrade"`) beside the `adrq_...` ID in `admin_request_id`.

**Delegated steps.** For a Claude Enterprise admin setup checklist step, `delegate_user_id` is absent when the delegate is an email address that has not joined the organization. `delegate_email` is present only when the delegate is not yet a member. Use `a.get("delegate_user_id") or a.get("delegate_email")`.